By default, the prompt of the advisor model goes uncached in the Claude API advisor tool (beta), where an executor model asks a more capable advisor for planning guidance. Caching that prompt takes an explicit cache-control object shaped like a cache breakpoint, with a `ttl` of `"1h"` or the default `"5m"`. The object goes in the tool definition's optional `caching` field, shown here with the one-hour value:

```json
{
  "type": "advisor_20260301",
  "name": "advisor",
  "model": "claude-opus-5",
  "caching": {"type": "ephemeral", "ttl": "1h"}
}
```